**We're rolling out a policy hook in Claude Code that parses its input with jq. What happens on a laptop without jq? I'd hate for it to just pass quietly.**

Make the failure visible. Claude Academy's example hook `api-policy.sh`, a `PostToolUse` script that checks API endpoint files after each edit, attaches a fallback to the jq call:

```bash
file=$(jq -er '.tool_input.file_path') || {
  echo "API policy hook: jq is missing or failed, so this edit was not checked." >&2
  exit 2
}
```

If jq is absent or fails, the block after `||` prints that sentence to stderr and exits with code 2. Exit code 2 puts the message in front of Claude, so Claude learns that the edit went unchecked. The edit itself stays in place, because a hook that runs after an edit cannot undo it.